"Prompting best practices," Anthropic's reference for prompting Claude, gathers all of the prompting techniques in one place. Its range runs from clarity and examples to XML structuring, role prompting, thinking, and prompt chaining. A developer who wants to learn any one of these, for instance how to organize a prompt with XML or how to chain prompts together, starts from this reference.